To log what Claude Opus 5.6 considered along with what it answered, a program needs summaries in the response's `thinking` blocks and a loop that tells block types apart. In the Anthropic Python SDK, both pieces look like this:

```python
import anthropic

client = anthropic.Anthropic()

response = client.messages.create(
    model="claude-opus-5-6",
    max_tokens=16000,
    thinking={"type": "adaptive", "display": "summarized"},
    messages=[{"role": "user", "content": "Split this monolith into services."}],
)

for block in response.content:
    match block.type:
        case "thinking":
            print(f"\nThinking summary: {block.thinking}")
        case "text":
            print(f"\nResponse: {block.text}")
```

From a shell, the same settings go as YAML to `ant messages create`, with `type: adaptive` and `display: summarized` under `thinking`.